If three authorization servers issue OAuth access tokens to your agents, an upgrade of self-hosted Claude Managed Agents can mean informing the administrators of all three. Each one accepts workload authorization grants, the beta feature in which your server signs a JWT identifying an agent, and each administrator needs to be told what changes about them. You find those changes before upgrading, in the new release's `CHANGELOG.md`.